Last Friday an Owner at a design agency typed several lines of guidance for Claude in Slack into the admin settings, closed the tab, and found the text missing on Monday.

The custom instructions field in Claude Tag doesn't save as you type. After editing, the Owner has to save from the bar that appears under the field.

To find the field again, open `claude.ai/admin-settings/claude-tag`, go to the **Channels** tab under **Claude's access**, open the page for the scope (the level where the guidance should apply), and select its **General** tab. The label depends on the page:

- **Slack instructions** on the **Slack** page, which covers every connected workspace and channel
- **Workspace instructions** on a workspace's page
- **Channel instructions** on a channel's page